# Two vocabularies, one conversation: MCP types and Claude API types

The Model Context Protocol (MCP) describes what a server offers in its own types: tools, prompt messages and resources. The Claude API has a different set: tools, messages, content blocks and uploaded files. An application that opens its own MCP connection, for example to a local server over stdio, sits between the two and has to translate.

The Anthropic SDK includes that translation as client-side MCP helpers, so nobody has to write the conversion code by hand. The helpers are meant to sit beside an MCP SDK for the same language, such as the TypeScript MCP SDK, so a project installs two things: the Anthropic SDK and the MCP SDK.

Four translations are covered:

1. MCP tools become Claude API tools for the SDK's tool runner, which handles tool execution automatically.
2. MCP prompt messages take on the Claude API message format.
3. An MCP resource turns into a content block that can go in a message.
4. An MCP resource turns into a file object ready for upload.

TypeScript and Ruby show how the same four jobs are spelled in different languages. A TypeScript project runs `npm install @anthropic-ai/sdk @modelcontextprotocol/sdk`. Its tool converter is `mcpTools(tools, mcpClient)`, whose result goes to `client.beta.messages.toolRunner()`. Prompt messages pass through `mcpMessages(messages)`, and a resource goes to `mcpResourceToContent(resource)` or `mcpResourceToFile(resource)` depending on whether a content block or an upload is wanted.

A Ruby project runs `bundle add anthropic mcp`, which brings in the official `mcp` gem that the helpers use. The four calls, in the order of the list above, are `Anthropic::Mcp.tools(tools, mcp_client)`, `Anthropic::Mcp.message(message)`, `Anthropic::Mcp.resource_to_contents(resource)` and `Anthropic::Mcp.resource_to_files(resource)`.